Someone maintaining a bike-share rebalancing planner wants to compare `claude-haiku-4-5-20251001` with `claude-opus-4-8` on the same nightly job. The job's scripts run on the company's own server, and he searches that server's setup for a model setting without finding one.

There is none to find. In Claude Managed Agents (beta), the model is configured on the agent. The environment, here a `self_hosted` one whose tool calls are executed by a worker process on his server, carries no model choice. Self-hosted sandboxes support every Claude model available in Managed Agents, including both of these.

He can set up one agent per model and point each session at the same environment. In Python:

```python
session = client.beta.sessions.create(
    agent=agent_id,
    environment_id=environment_id,
)
```

Passing the other agent's ID as `agent_id` changes which model handles the job, while `environment_id` stays the same.